To watch logs and status as they change, Claude needs to receive new output as it appears. Claude Code provides this by running a command in the background and returning its output to Claude one line at a time. The tool responsible for both steps, running the command and feeding the lines back, is called Monitor.